**Question from an experienced Go dev:** With union types I normally unwrap first and read fields second. For Claude Managed Agents stream events, do I need a case per event type just to see whether permission is being asked?

**Expert reply:** No unwrapping is needed for that. `stream.Current()` returns an `anthropic.BetaManagedAgentsStreamSessionEventsUnion`, and both `EvaluatedPermission` and `ID` are readable on the union itself in the Anthropic Go SDK. So the loop tests every event for an `ask` (a tool call paused for your decision) first, and the type switch then runs on that same event:

```go
for stream.Next() {
    current := stream.Current()
    if current.EvaluatedPermission == anthropic.BetaManagedAgentsAgentEvaluatedPermissionAsk {
        fmt.Println("paused call:", current.ID) // decide and confirm here
    }
    switch event := current.AsAny().(type) {
    case anthropic.BetaManagedAgentsAgentToolUseEvent:
        fmt.Printf("\n[Using tool: %s]\n", event.Name)
    }
}
```